**Q: A colleague says our internal Claude usage needs its own organization rather than a third workspace. Overkill?**

That depends on whether you plan to adopt Enterprise Frontier Safeguards. A platform that splits customer traffic for zero data retention (ZDR) normally keeps its own usage in a third workspace, account, project, or subscription, apart from the eligible and ineligible customer groups. If Enterprise Frontier Safeguards is in your plans, your colleague is right: use a separate organization for your own usage instead, so that you move your traffic only once. Don't create that organization yet, though. A new organization might start without Legacy ZDR, so plan its setup with your Anthropic account team first.